Two status codes tell apart the spending stops on Claude Platform on AWS. HTTP 429 comes back when usage hits the monthly cap belonging to your usage tier. HTTP 400 comes back when usage hits an amount that you configured, and you can clear it by increasing or deleting that amount, or by waiting for 00:00 UTC on the first of next month. The 400 case is the organization or workspace spend limit.